The developer of a documentation-site editor wrote a forgiving search for Claude's edits: it looks for the closest-looking paragraph and changes the first hit. Occasionally a neighboring paragraph gets rewritten.

Those edits arrive as `str_replace` commands from the text editor tool, `str_replace_based_edit_tool`, on the Messages API. Each one carries `old_str`, the text to find, and `new_str`, its replacement:

```json
{
  "command": "str_replace",
  "path": "primes.py",
  "old_str": "    for num in range(2, limit + 1)",
  "new_str": "    for num in range(2, limit + 1):"
}
```

This command requires an exact match, so the approximate search should go. Checking uniqueness is the application's job: it should confirm that the old text occurs exactly once and only then apply the edit. With zero matches or several, it should return an appropriate error message in a `tool_result` marked `"is_error": true`. Single-location matching avoids unintended edits.